`adspirer-social-advertising-agent` is the agent included in the Adspirer Social Ads plugin for Claude. Using the Adspirer Social Ads skills, it coordinates Meta and TikTok campaign analysis, creative research, planning and approved paused builds. The plugin's listing says to use the agent for multi-step paid-social work.